Uploading a folder of PDFs to the Files API and collecting their IDs does not require writing an integration. The same holds for finding out which recent agent sessions errored, or for tracing through a session's events to where the agent got stuck. Install and authenticate the `ant` CLI, the Claude API's command-line tool, then state the task to Claude Code. It runs the `ant` commands itself, parses the structured output they return, and completes the request from those results.